An events coordinator named Kwame is preparing to invite sponsors to a regional trade fair. He needs to set up a new round of outreach and look back at the one he ran last spring, and he wants to know which tools deal with that side of the job if he works through Claude.

Kwame's outreach runs in lemlist, whose plugin is listed in the Claude marketplace on claude.com. The listing says users can manage lemlist campaigns through natural conversation, and three of its ten tools relate to campaigns:

- `create_campaign_with_sequence`
- `get_campaign_details`
- `get_campaign_sequences`

One name starts with `create_` and two start with `get_`. Going by those names, `create_campaign_with_sequence` matches his new sponsor campaign, while `get_campaign_details` and `get_campaign_sequences` match his look at the earlier one.